**Test plan: rejecting bad workload authorization grants**

A workload authorization grant is the short-lived JWT that Anthropic sends to your OAuth token endpoint on behalf of an agent in Claude Managed Agents (beta, by request). No access token may be issued until ten checks pass: issuer, signature, type, audience, time, resource, your own identifier (`aud_tenant`, if you use it), caller, scope, and replay. Each case below starts from a valid grant and changes one thing.

| Change | Expected result |
| --- | --- |
| `iss` is not a stored customer issuer | Reject |
| `alg` is `none` or an HMAC algorithm | Reject |
| `alg` differs from the `alg` of the issuer's key named by `kid` (currently `ES256`) | Reject |
| Signature fails against that key | Reject |
| `typ` header is not `oauth-wag+jwt` | Reject |
| `aud` is your server's issuer as a string | Accept |
| `aud` is an array holding only your issuer | Accept |
| `aud` array holds your issuer and a second value | Reject |
| Current time is before `nbf` or after `exp` | Reject |
| `resource` names an MCP server the customer may not use | Reject |
| The customer's policy excludes the agent | Reject |
| `scope` asks for more than the caller is allowed | Reject |
| `scope` is absent | Check against your default scope |
| `jti` was already accepted | Reject |

Servers that use `aud_tenant`, the identifier you assign to a customer account, need three more cases. A grant lacking it is rejected. A grant naming an account that doesn't belong to the customer identified by `iss` is rejected. A valid grant yields a token for the named account.

If your server also checks `iat`, the signing time, confirm that it tolerates a few seconds of clock skew.